**About to write an MCP-to-Claude translator in Go**

*My plan for the sprint: list the tools on our MCP server, wrap each one by hand, and register them with my Go agent's tool runner. Sanity check?*

Drop that ticket. The Claude Go SDK already turns an MCP server's tools into runner tools, so the bridge code you're describing is something you shouldn't write. Use the SDK's conversion and give the resulting tools to the tool runner (beta), the helper that executes tool calls and feeds results back to Claude until it stops calling tools.

The same conversion exists in the Python, TypeScript, Java, Ruby, PHP and C# SDKs. Rust is outside that list: it has no tool runner, and agents there use the manual loop.